**Provider review replaces the built-in Auto mode check**

On Claude Desktop 19.9903.1 or later in a 3P deployment, the request to review an Auto mode action goes to the model provider once Claude Code's built-in safety check has ended for all organizations. This holds even in places where server-side Auto mode checks are turned off. Selecting a classifier model can't revive the ended check, and on those versions the selection does nothing. The leftover setting is `autoModeClassifierModel`, which an administrator of Claude Desktop on 3P should delete after the check has ended and every device has been updated.